**A search box gets clicked but nothing is typed**

An executor that picks out only the first `tool_use` block can produce this symptom with Claude's browser use tool (`browser_toolset_20260801`). Filling in a search form may be requested as three blocks in the same assistant turn: `left_click` on the field, `type` with the query, and `key` with `Enter`. Code written for exactly one call per response misses the second and third. The fix is to iterate every `tool_use` block in `response.content`. A turn that carries multiple member calls like this is known as a batch action.